ZDR for Claude Code (zero data retention) and a custom conversation retention period both leave Security posture attestations in claude.ai in place. An attestation records how an organization stands on a security control and consists of fields and a written comment. Under ZDR for Claude Code, Anthropic stores the fields and stores the comment. When the organization's custom conversation retention period passes, the fields are kept and so is the comment.